# How to add a header-based credential to a Claude Tag Bundle

This procedure uses the beta Create Bundle Credential endpoint of the Claude API to store an API token for an outside service, so that Claude Tag adds it to requests from sessions that use the Bundle.

1. Find the Bundle's identifier, which starts with `capp_`, and place it in the URL.
2. Supply the three required body fields: `allowed_hosts`, `auth` and `display_name`. The name is a single line of at most 255 characters. A fourth field, `path_prefixes`, is optional.
3. Set `auth.type` to `"bearer"` and list the headers to send.

```bash
curl https://api.anthropic.com/v1/organizations/claude_tag/bundles/$BUNDLE_ID/credentials \
    -H 'Content-Type: application/json' \
    -H 'anthropic-version: 2026-10-21' \
    -H 'anthropic-beta: experimental-claude-tag-2026-10-21' \
    -H "Authorization: Bearer $ANTHROPIC_API_KEY" \
    -d '{
          "allowed_hosts": ["api.example.com"],
          "display_name": "Example service token",
          "auth": {
            "type": "bearer",
            "headers": [
              {"name": "Authorization", "value": "Bearer sk_..."}
            ]
          }
        }'
```

The `headers` array holds 1 to 16 entries. A `name` can be up to 128 bytes and a `value` up to 8,192 bytes. Write the entire header value, scheme included: the word `Bearer` belongs inside `value`. When a session sends a header with the same name, the stored header replaces it. Header values are never returned.

4. If the call times out or fails with a 5xx status, send the same request again. An HTTP 409 on the repeat is what the endpoint returns when the credential was already stored.